Suppose an organization has legacy zero data retention (Legacy ZDR), under which Anthropic does not store prompts or responses at rest after the API response returns, except where needed to comply with law or combat misuse. A developer there adds a feature to an existing `/v1/messages` call. If the feature eligibility table shows "No" for that feature, Legacy ZDR does not cover it, even though the endpoint has not changed. One Claude API feature in this position is code execution.